**If I come back to a half-finished job in Cowork and say "pick up where we left off", which part of Cowork Memory is supposed to handle that?**

That phrase belongs to the `do` skill. In the Cowork Memory plugin, `do` is described as "the memory-aware task runner": it executes a task using memory for context. The plugin's Claude marketplace listing says to use it when the user says things like "do X", "implement Y", "fix Z", "build this", "continue working on" or "pick up where we left off". The list covers direct instructions to carry out work as well as requests to resume earlier work.